When a teacher wants something different on just one student sheet, the content common to all tiers has to stay a single copy. Claude places the change in the blocks of the affected tier document and does not fork the shared material. The revised tier still follows the subject file's R4 rules on below-level scaffolds and their density cap, along with the fade pattern of R7, the progressive scaffolding rule. This is how Anthropic's `k12-lesson-differentiation` skill handles single-tier revisions.